**A Claude Code deprecation reversed by community feedback**

Community feedback led Claude Code to withdraw a deprecation on November 4, 2025, in version 2.0.32. The feature concerned had been marked deprecated on October 30, 2025 in version 2.0.30, with five suggested replacements: plugins, CLAUDE.md, and the flags --append-system-prompt, --system-prompt and --system-prompt-file. That feature was output styles, whose options appeared under the `/output-style` command.